`agent.tool_execution` is the span that serves as the primary record of what the model did to a document in the Claude for M365 add-in. It has SpanKind `INTERNAL`, and a tool call gets at most one. Normally its parent is the `agent.stream` span of the model call that requested the tool. When the tool starts after that model call has ended, the parent is the turn's root span, `agent.query`. A PowerPoint slide worker's call is the exception and sits under the `delegate_slides` call's span. Claude Enterprise organizations and direct-provider deployments receive these spans on a custom OpenTelemetry collector.